HTTP 403 refusals on a connected Remote Control session don't end it immediately. Once an interactive Claude Code session is connected to claude.ai/code or the Claude app, Claude Code retries for up to three minutes when something between your machine and Anthropic's servers answers with 403, which can happen after a VPN or network change. Refusals that last longer cause a disconnect, and the stated reason identifies what refused: a network edge, or a proxy, VPN, or firewall on your own network.